A graduate student has survey data in a GitHub repository and wants Claude to clean it, fit a regression, and plot the results while her laptop is closed. She has started writing a long list of install commands for pandas and scikit-learn, assuming the remote machine will be bare.

Most of that list is unnecessary. A Claude Code cloud session, which runs on a remote VM from a fresh clone of the repository, comes with Python 3.x and data packages such as pandas, SciPy, matplotlib, and scikit-learn. It also has pip, poetry, and uv for packages, and black, mypy, pytest, and ruff for formatting, type checking, testing, and linting. She can start a session at claude.ai/code and ask for the analysis directly.

Cloud sessions are available on Pro, Max, Ultra, and Team plans, and to Enterprise users whose seat includes Claude Code.